The `not_checked` answer in `sensitivity_labels.type` covers label reads that Anthropic skipped or didn't finish. Label reads belong to the file checks beta in Claude Enterprise Inference hooks, and while Anthropic pauses them, files able to hold a Microsoft Purview label come through in file frames with this answer. An AI security server that denies it will sometimes refuse harmless files, since a read can be skipped, slow, or failed. One that allows it admits labeled files on each skip or failure, and a file can be built to make the read fail.